**Under its own limit, yet still constrained?**

*Puzzled. Each of our Claude Platform workspaces has its own rate limit, and added together they exceed the organization's. I assumed a workspace that stays inside its own number is always safe. Wrong?*

That assumption doesn't hold. The platform allows workspace limits whose total is larger than the organization's limits, but the organization-wide limits apply at all times no matter what the workspaces add up to. A workspace limit is a ceiling for that workspace, not a reserved share of capacity.

In your setup, several busy workspaces can each remain under their individual caps while their combined traffic reaches the organization's limit, and the organization's limit is what governs at that point. If one workspace needs room, reduce the caps on the others.